Checking a general ledger (GL) balance against a subledger, a bank statement or data from a third party is the job Anthropic assigns to the skill named `reconciliation`, which takes the arguments `<account> [period]`. It is defined in `finance/skills/reconciliation/SKILL.md`, inside the finance plugin of the anthropics/knowledge-work-plugins repository on GitHub. Users should not treat its help as financial advice, which the skill says it does not give. In its own words, "All reconciliations should be reviewed by qualified financial professionals before sign-off."